**I already set up permission rules for the Claude Code CLI. Does the VS Code extension need its own separate set?**

It doesn't. The Claude Code VS Code extension picks up permission rules from the same places as the Claude Code CLI: your user, project, and local settings files, plus your organization's managed settings. A rule stored in one of those places is picked up by the extension too.

When you want to add a rule, such as an `ask` rule that makes Claude check with you before it uses a tool or a `deny` rule that turns a tool off, you have two routes. Type `/` in the prompt box at the bottom of the chat panel and select **Permissions**, or edit `~/.claude/settings.json` directly.